**Design note: who controls the CMEK key for Claude Platform on AWS**

With customer-managed encryption keys (CMEK) on Claude Platform on AWS, access to the AWS KMS key is defined by a key policy you write in advance. That policy gives your AWS account full admin control and grants the service principal `aws-external-anthropic.amazonaws.com` the access it needs.

For this reason the permission steps of the KMS **Create key** wizard stay blank. No key administrators are selected, no key users are selected, and **Other AWS accounts** gets no entries. On the **Edit key policy** step, your policy replaces whatever is there in full.

Control of the key carries lasting responsibility once it is attached to a workspace:

- **The binding is permanent.** An attached key cannot be removed from its workspace, and a different key cannot take its place. A design that assumes moving the workspace to a new key later will not work.
- **Deletion loses data.** If the key is deleted, the data it protects is beyond Anthropic's ability to recover. Because your account administers the key, preventing deletion falls to you.
- **Use of the key is recorded.** From the time the key takes effect, CloudTrail logs the calls made to it.

Decide on the key and on who can administer it before anyone clicks **Confirm** on the attach step in the Claude Console.